**Q: I've built plenty of integrations, and my usual headache is finding the right tool and its current parameters. How does the MakeBox for GoHighLevel plugin for Claude deal with that?**

It includes a skill for that job, `makebox-ghl-api`. The skill works in two parts. First it finds a GoHighLevel capability in the MakeBox MCP catalog, MakeBox MCP being the Model Context Protocol connection through which the plugin links GoHighLevel to Claude. Then it selects a registered tool for that capability together with the tool's current schema and restrictions. The plugin's Claude marketplace listing describes the skill this way: "Find a GoHighLevel capability in the MakeBox MCP catalog and select a registered tool with its current schema and restrictions."